`TextDelta` is the Anthropic PHP SDK class for a fragment of text in a streamed Claude API response, and its `text` property holds the characters. It appears as the `delta` of a `RawContentBlockDeltaEvent`. Both classes are imported from `Anthropic\Messages`. With `$stream` returned by `$client->messages->createStream(...)`, two `instanceof` checks select the text fragments so they can be echoed on arrival.

```php
use Anthropic\Messages\RawContentBlockDeltaEvent;
use Anthropic\Messages\TextDelta;

foreach ($stream as $event) {
    if ($event instanceof RawContentBlockDeltaEvent && $event->delta instanceof TextDelta) {
        echo $event->delta->text;
    }
}
```